**Q: I figured that as long as sandboxes are down after a database restore, our self-hosted Claude Managed Agents can't touch anything. One agent really shouldn't use its vault credential, though. Am I covered?**

Stopped sandboxes don't cover that case. Unfinished turns can restart as soon as the servers start, and their model calls and MCP calls restart with them. You can only pause the agent again once the servers are up, so there is a window in which it could use the credential.

If the agent must not use a vault credential even for a few minutes, revoke it before you restore. Do so at the service that issued the credential.